**Cheat sheet for bad tool input under eager streaming?**

*Terse version, please. Python SDK, Claude API, tool has `eager_input_streaming` on. What can go wrong with the arguments, and how do I spot each case?*

Eager input streaming sends a tool's input as Claude generates it, and the server stops validating that input. The Python SDK's tolerant parser then has three failure outcomes:

| Input | Parser result | Your check |
|---|---|---|
| Truncated | Partial object | `stop_reason == "max_tokens"` |
| Malformed JSON | Can be a silently truncated object | Validate the parsed input before running the tool |
| JSON that cannot be parsed at all | `ValueError` | Catch it around the stream iteration |

Only the last row raises. The first two hand you an ordinary-looking object, so an exception handler alone leaves them undetected.